The `/model` command in Claude Code 2.1.345, when used on Bedrock and Vertex, also lists versions older than one pinned with a setting such as `ANTHROPIC_DEFAULT_OPUS_MODEL`. Anyone who wants a list of their own can set it with `modelPicker`. The release added warnings on Bedrock and Vertex as well, shown when region settings don't fit the model or when only some of the model settings have `[1m]`.